A theater's marketing lead receives four scoring criteria for the Claude-powered tool that writes show announcements. Nothing on the list covers the running time, and she cannot tell whether the developer forgot it or left it out on purpose.

The build-eval workflow for Claude-powered apps avoids that uncertainty by having a rubric proposal show its work. Alongside the criteria being kept, it lists the ones that were considered and left out, each with a line on why:

- Kept: gives the correct dates and venue.
- Left out: states the running time, because many input briefs omit it.
- Left out: names the director, because the website shows credits elsewhere.

With both lists in view, the marketing lead can pull a dropped criterion back in. She might restore the running time because families ask about it, rather than wonder whether anyone thought of it.